**Q: Before we launch Enterprise Frontier Safeguards for customers, what account structure does Anthropic expect? Our engineers' own Claude usage runs through one place today.**

That place stays for your engineers only. When you offer Enterprise Frontier Safeguards (EFS) to your own customers, called end customers, you serve all of them from an external organization and keep it separate from the organization you use internally.

Two platforms draw the boundary with a different unit:

- **Claude Models on Google Cloud (Google managed):** serve end customers from a separate project instead.
- **Amazon Bedrock:** serve end customers from a separate account instead.

The rule covers every end customer, whether the offering they use is classified as promptable or non-promptable.